Keeping or reverting a change becomes mostly luck when its real effect is too small for the eval to detect. Anyone iterating on a Claude-powered app against a fixed eval should therefore spend rounds on changes big enough to register. One exception applies: a fix the user requested by name still gets its round, with a note in the status message if its effect is expected to be undetectable. The threshold that separates visible changes from invisible ones is the eval's noise floor.